A consulting firm's proposal-writing agent runs on a self-hosted Claude Managed Agents server with web access turned on. The developer wants a sign-off before the agent looks something up or opens a page, and has been relying on a line in the prompt that says "ask first."

Permission policies in Claude Managed Agents cover this need. They can require approval before an agent searches the web with `web_search` or fetches a page with `web_fetch`. This is a different control from the server's domain settings: `web_tools.allowed_domains` and `web_tools.blocked_domains` limit which sites agents read, but each search query still goes to the search service. To put an approval step ahead of the search or fetch itself, the developer uses a permission policy that requires approval for those actions.